An architect at a regional utility has inherited a billing system written decades ago in COBOL and running on a mainframe. Management wants it moved to the cloud, and her fear is that pricing rules buried in the old programs will get lost along the way.

Among the specialized agents listed in Anthropic's guide "Scaling agentic coding across your organization" (insights as of August 2025) are migration and modernization specialists, which are purpose-built agents for specific technology transitions. The guide's example matches her case. A legacy-to-cloud agent might understand an organization's existing mainframe COBOL patterns and systematically convert them to containerized microservices, maintaining business logic while updating architecture.

The guide says "might," so this is an illustration of what such an agent could do. It appears as one of several examples of agents that teams build on agentic coding platforms like the Claude Code SDK.